After server-side fallback (a Claude API beta) moves a refused request to a new model, that model loses three things. It can't read the first model's prompt cache, because a cache belongs to one model. It answers without any preserved thinking blocks that it can't read. Images from MCP tools are left out, with no error. What carries over is server tools, the MCP connector, the advisor tool, compaction and context editing. One caveat applies there: a declined summary doesn't fall back.